**Memory on, memory off, identical results**

*I added a memory store to my Claude agent and the eval didn't budge. I'm about to write this up as a model limitation. Reasonable?*

Not yet. When an eval comes back as though a mechanism does nothing, whether that is a memory store or a tool, inspect the wiring before you conclude that the model can't do the task. Write a value to the store and read it back along the path your eval uses. If the mechanism is a tool, look at the agent's tool list and confirm that it is there. The `/claude-api hillclimb` workflow, which iteratively improves a Claude-powered app against a fixed eval, requires this probe before round 1, ahead of trusting any score.